A code host, an issue tracker, and internal documentation are the kinds of tools a healthcare organization can let Claude use from Slack, provided they never contain protected health information (PHI). Health record systems, clinical systems, and tools for communicating with patients are left out. Email and calendar are assumed to carry PHI, so they wait until the compliance team has confirmed they don't. The reason for this line is that Anthropic's Business Associate Agreement does not cover Claude Tag, the Claude app for Slack channels through which those tools would be connected.